`secret_store.kubernetes.role` (`CMA_SECRET_STORE__KUBERNETES__ROLE`) is the Vault role that a self-hosted Claude Managed Agents server logs in as. It's required when `secret_store.type` is `hashicorp_vault` and the login method is `kubernetes`. Bind the role to the server's service account. `secret_store.kubernetes.mount_path`, where Vault mounts this login method, defaults to `kubernetes`. `secret_store.kubernetes.service_account_token_file`, the path of the token presented at each login, defaults to `/var/run/secrets/kubernetes.io/serviceaccount/token`.